`claude_code_runner_pool_secret_minted` and `claude_code_runner_pool_proxy_key_minted` are Claude Compliance API activities (`GET /v1/compliance/activities`) for two different keys of a Claude Code self-hosted runner pool. The first records minting a registration key, which runners present to join the pool. The second records an administrator minting an agent proxy key, which a customer-run agent proxy trades for short-lived proxy tokens and which cannot register runners. Neither key is ever recorded.